**Q: What skills ship in the Remote.com plugin for Claude?**

Eight skills are included in the Remote.com plugin, which connects Claude Code to Remote's HR and payroll tools. Five carry the remote-api prefix, and three are named for work done in Remote itself:

- remote-api-auth
- remote-api-forms
- remote-api-integration
- remote-api-onboarding
- remote-api-webhooks
- remote-payroll-and-payslips
- remote-reporting
- remote-time-off-workflow

Someone building against the Remote.com REST API would look to skills such as remote-api-auth or remote-api-webhooks. Viewing payslips, downloading reports and handling time-off requests fall to the last three skills in the list.